The revenue quality score is Step 4 of the `unit-economics` skill in Anthropic's private-equity plugin (anthropics/financial-services). It synthesizes the analysis of a private equity target into a table in which six factors are each scored from 1 to 5: recurring percentage, net retention, customer concentration, cohort stability, growth durability and margin profile. The table has a notes column and ends with an overall score.